**Search results that miss the point of a passage**

Priya maintains a question-answering tool for an engineering consultancy. It splits long project reports into pieces, indexes them, and hands the best matches to Claude. Users complain that the tool often pulls the wrong passage, and when Priya reads the stored pieces one at a time she sees why: a paragraph on its own gives no hint of the report around it.

Her tool is a RAG (retrieval-augmented generation) pipeline, and the technique that fits is contextual retrieval. It raises the pipeline's accuracy by addressing a basic side effect of chunking: once a document is cut into chunks, every chunk loses its link to the broader document. Priya adds a step in which Claude reads each chunk alongside its source document and writes a short situating snippet, and she indexes snippet and chunk together.